**Q: I figured the Claude API silently discards thinking blocks that no longer match an edited conversation. Isn't that the default?**

No. Where the preserved-thinking check is enforced, a request that fails it is rejected by default. The check ties each thinking block to the conversation that produced it, and edits to `system`, `tools` or earlier messages invalidate those blocks.

Dropping the failing blocks is something you opt into through a request field. That field needs a beta header, and so does the response's list of dropped blocks.

Dropped blocks go unbilled, but the session may still get more expensive, because the model may think again to rebuild the reasoning it lost. Checked models and failure behavior change with releases; the Preserved thinking documentation has the current field, header and rules.